`dialogExpiry` is a Claude Code setting that controls a waiting period. When a dialog is forwarded to Remote Control or to an SDK host, this key sets how long Claude Code waits for an answer before it cancels the dialog. It can go only in user settings (`~/.claude/settings.json`) or in the managed settings an organization deploys, and not in project or local settings files.